**`private_key_jwt` in the Claude apps gateway**

`private_key_jwt` is the certificate client authentication method that Claude Code 2.1.284 added to the Claude apps gateway. It operates between the gateway and the gateway's identity provider. The changelog states who it is for: identity providers that issue certificate credentials instead of client secrets. Deployments with such a provider are the ones this addition serves.